Before approving a feature that summarizes board-game reviews, a founder wants a monthly cost estimate. His developer expects 10 million input tokens and 2 million output tokens. Claude Platform prices each model per million tokens (MTok), with separate input and output rates.

| Model | Input / MTok | Output / MTok | This workload |
| --- | --- | --- | --- |
| Claude Fable 5.2 | $8 | $40 | $160 |
| Claude Opus 5.6 | $4 | $20 | $80 |
| Claude Sonnet 5.6 | $2 | $10 | $40 |
| Claude Haiku 5.5 | from $0.10 | from $0.50 | from $2 |

For Claude Opus 5.6, the sum is 10 × $4 plus 2 × $20. The Claude Haiku 5.5 figures are starting ("from") prices, so its total is a floor rather than a fixed quote. At the listed rates, an output token costs five times an input token on all four models.